**Custom roles in the Admin API: a catalog to read**

Custom roles of a Claude Enterprise organization are visible to the Admin API but cannot be edited through it. Their management happens in claude.ai organization settings, and holding `write:rbac_groups`, the scope for group writes, makes no difference. Reading them takes `read:members`, as in this Python SDK example:

```python
client = anthropic.Anthropic()

roles = client.beta.organization.rbac_roles.list(limit=20)

for role in roles:
    print(f"{role.id}: {role.display_name}")
```